**Address failures on the `API:` line of `doctor`**

The `API:` line of `claude self-hosted-agent-proxy doctor` can fail over the outbound address of Claude Code's self-hosted Agent Proxy in two ways, each with its own fix:

* **An address that the environment doesn't allow**: ask the organization admin who set the environment's address list to add the proxy's outbound address.
* **An IP address outside the organization's `allowed range`**: add the proxy's outbound address to your organization's IP allowlist.